`az keyvault key create` with the flags below builds an AES key for Claude's customer-managed encryption keys (CMEK), restricts it to wrapping and unwrapping, and applies the organization tag. Run it in Bash; in the Azure portal, switch Cloud Shell to Bash first.

```bash
az keyvault key create \
  --vault-name <your-vault-name> \
  --name <your-key-name> \
  --kty oct-HSM --size 256 \
  --ops wrapKey unwrapKey \
  --tags anthropic-org-<ORGANIZATION_UUID>=true
```

`<ORGANIZATION_UUID>` is your Anthropic organization ID in lowercase, and AES requires a Premium vault. For RSA, swap in `--kty RSA-HSM --size 3072` (Premium vault) or `--kty RSA --size 3072` (any vault).